**Q: Did Bedrock support always ship inside the Anthropic Python SDK? I'm looking at a very old environment and trying to work out when it showed up.**

No, it arrived at a specific point. The Anthropic Python SDK (anthropic-sdk-python) included the Bedrock SDK in the package with version 0.14.0, released on 2024-01-31. Bedrock here means Amazon Bedrock. An environment pinned to 0.13.0 or anything earlier predates that inclusion. Note that 0.14.0 was only the first step: the Messages API was added for Bedrock in a later release, version 0.18.0 on 2024-03-04. If your old project needs Messages calls through Bedrock, check its pinned version against 0.18.0 as well as 0.14.0.